**`Model ... is restricted by your organization's settings`**

This Claude Code notice reports that a model is blocked and names the model the session uses in its place:

```text
Model "claude-opus-4-8" is restricted by your organization's settings. Using claude-sonnet-4-6 instead.
```

Here the session runs on `claude-sonnet-4-6`. The restriction has one of two origins. Either an organization admin disabled the model in the claude.ai admin console, or managed settings exclude it, through an `availableModels` allowlist or a `deniedModels` list.